An engineer at a tutoring startup estimates token consumption by counting words in each prompt and reply. The estimate is unnecessary, because a Claude Messages API (`POST /v1/messages`) response reports token counts in its `usage` object. These are the counting fields in Anthropic's example response:

```json
"usage": {
  "cache_creation": {
    "ephemeral_1h_input_tokens": 0,
    "ephemeral_5m_input_tokens": 0
  },
  "cache_creation_input_tokens": 2051,
  "cache_read_input_tokens": 2051,
  "input_tokens": 2095,
  "output_tokens": 503,
  "output_tokens_details": {
    "thinking_tokens": 0
  }
}
```

Four counts sit directly in `usage`: `input_tokens`, `output_tokens`, `cache_creation_input_tokens` and `cache_read_input_tokens`. The nested `cache_creation` object holds `ephemeral_1h_input_tokens` and `ephemeral_5m_input_tokens`, and `output_tokens_details` holds `thinking_tokens`. She can log these values per request. A request that uses server tools can call the model more than once, so `usage.output_tokens` can exceed the request's `max_tokens`.